**Q: Counting tokens for a request that continues a paused turn. Which errors can that throw?**

The Claude API's beta `POST /v1/messages/count_tokens` endpoint accepts a `resumption` parameter so that you can count the request continuing a paused turn. That request must match the paused request in the fields this endpoint accepts, and counting does not use the token up. Five resumption codes can appear in `error.details.error_code`. With HTTP status 400, you may see `resumption_request_changed`, `resumption_token_invalid`, `resumption_token_required` or `resumption_token_unusable`. The remaining code, `resumption_token_check_unavailable`, is returned with HTTP status 529. The endpoint can also return the general HTTP errors of the Claude API.